A site reliability engineer named Tomasz has a maintenance window coming up. Before it starts he wants to quiet some alarms, review the rules behind them and check where notifications are sent. His company uses Grafana, and he asks whether this kind of work is within reach from Claude.

Alerting is one of the areas that the Grafana MCP Server, a plugin in the Claude marketplace on claude.com, says it gives access to. Its listed tools include four for this area:

- `alerting_manage_rules`
- `alerting_manage_routing`
- `alerting_manage_silences`
- `get_alert_group`

Going by the names, Tomasz's three jobs line up with the three tools that begin with `alerting_manage_`: silences for the alarms, rules for the review and routing for the notifications. The fourth, `get_alert_group`, concerns an alert group. He adds the plugin with "Add to Claude" on its marketplace listing.